A job that requests very long outputs in batches should have its per-request limits checked before it switches models. Teams leaving Claude Sonnet 5, Claude Sonnet 5.5, or Claude Opus 4.6, 4.7, 4.8, 5, or 5.5 need to hold every batch request to no more than 128,000 output tokens on Claude Opus 5.6. The figure counts output tokens, and it applies to each request individually.